`group` lists every dimension on each row of Claude's Usage and Cost Analytics API (beta), and a `null` there has three possible causes. The dimension may be absent from `group_by[]`. It may be grouped while this particular row lacks a value, as with `model` on code execution usage. Or it may not apply to the organization, such as `slack_channel_id` outside Claude Enterprise, in which case every row shows `null`.